Staging in one workspace and production in another means two lockfiles, since `ant apply`, the `ant` CLI command for Claude API resources as code, refuses a lockfile whose organization or workspace differs from that of the credentials. Left alone, the command looks upward from the current directory for its lockfile. To pick the right one for each target explicitly, use `--lock-file <path>`.

```bash
ant apply --yes --lock-file <path> .
```